**Q: First time giving Claude subagents. Should I worry more about it ignoring them or leaning on them too much?**

Overuse is the thing to watch. Claude's latest models orchestrate subagents natively: they recognize when delegating work to a specialized subagent would help and do so without explicit instruction. Your part is to make subagent tools available and describe them well in the tool definitions.

Two models deserve attention. Claude Opus 4.6 has a strong tendency to use subagents and might spawn them where a direct approach is enough, such as exploring code when a grep call would be faster and sufficient. Claude Opus 5 also delegates more readily than prior models. If you see excessive delegation, add prompt guidance on when subagents are warranted and when they aren't.